Tomás wrote a teardown checklist for his team's MCP tunnels. Its first step reads "retire each certificate by hand", and only after that does it shut down the tunnel. With several certificates per tunnel, the checklist is slow and people skip lines.

The Archive Tunnel endpoint of the Claude Tunnels API makes the first step unnecessary. A call to `POST /v1/tunnels/{tunnel_id}/archive` archives the tunnel, and every non-archived certificate on that tunnel is archived in the same operation. Tomás shortens the checklist to a single request, sent with the required header `anthropic-beta: mcp-tunnels-2026-06-22`.

He adds a warning in place of the deleted step: the operation is irreversible, so the certificates go with the tunnel for good. He also notes that the Tunnels API is a research preview and may change without a deprecation period.